`get_current_time` illustrates a Model Context Protocol (MCP) `Tool` with no parameters. The `inputSchema` field is required in the 2026-07-28 schema, so the definition still includes one: an object schema that lists no properties and sets `additionalProperties` to `false`. The root `type: "object"` stays because tool arguments are always JSON objects.

```json
{
  "name": "get_current_time",
  "description": "Returns the current server time",
  "inputSchema": {
    "type": "object",
    "additionalProperties": false
  }
}
```